**Q: As I understand it, my personal free Zoom account is enough for trying out API calls, but I'd have to move up a tier to test the SDKs. Have I got that right?**

You have. The testing guide in the Zoom plugin for Claude, published in Anthropic's knowledge-work-plugins repository, lists your own Zoom account as the first option for test accounts and suggests it for initial development. It says the free tier works for basic API testing, while a Pro account is needed for SDK testing. With this option, you create your test meetings manually.

The guide gives two other routes to test accounts: a Zoom Developer Sandbox, which ISV partners can request, and test users created through the API, which requires an admin account.